The PowerPoint XML Reference of the pitch-deck skill in anthropics/financial-services includes a visual verification list for tables, headed as applying to an exported image of the slide. It names three signs that a PowerPoint table is an actual table object rather than text with separators. Columns align perfectly regardless of content length, cell borders are consistent, and selecting the table selects all cells as a unit.